**We're keeping a managed settings file next to the Enterprise Admin Console. Now that the OTLP endpoint is in the console, can I strip the telemetry variables from that file?**

Wait for the right version on each computer. An organization that keeps Claude Code managed settings beside the console should leave `CLAUDE_CODE_ENABLE_TELEMETRY` and the `OTEL_` variables in them until the computer has Claude Code 2.1.331. If the computer uses `allowedAdminConsoleOrgUUIDs`, the threshold is 2.1.336. Earlier versions export only where these variables say, so the fields on the **Telemetry & updates** page don't direct their export. Also, if your collector requires a token and some sessions don't use your connection, set an **OTLP headers helper script** before removing them.